**Email delivery of a Claude gift subscription**

Email delivery was one of the two ways to send a Claude gift subscription while gifts were available to buy. With this option, the gift went straight to the recipient's inbox. The email contained the personalized message written by the giver, along with a button for redeeming the gift. Claude gift subscriptions are currently unavailable for new purchases.